`Not logged in · Please run /login` is a message that the chat panel of the Claude Code VS Code extension can show when it needs you to sign in. A sign-in screen opens automatically, and completing sign-in there is the fix. If no such screen opens, open the Command Palette (`Cmd+Shift+P` on Mac, `Ctrl+Shift+P` on Windows and Linux) and run **Developer: Reload Window**.